**My projects are spread over several ecosystems, not only Ethereum. Which chains does the BlockchainQuery plugin for Claude cover?**

BlockchainQuery's listing in the Claude marketplace names six supported protocols: EVM, Solana, Cosmos, Sui, Near and Tron. Two of them are families of networks. EVM, short for Ethereum Virtual Machine, covers Ethereum, Arbitrum, Base, Polygon, Optimism and 35+ more. Cosmos covers Osmosis, Pocket, Akash and 10+ more. Solana, Sui, Near and Tron are each listed by name alone, with no further networks under them. Across all six protocols, the listing puts the total at 60+ networks.